# Specification: a pre-flight linter for schemas sent to Claude

**Purpose.** Catch schema problems in continuous integration, before a request to the Claude API's structured outputs feature does. The feature constrains JSON outputs and strict tool inputs (`strict: true`) to a JSON Schema.

**Severity levels.** *Error* marks something that is unsupported or returns a 400 error. *Warning* marks a keyword that the API accepts without enforcing, which no failed request will reveal.

**Rule 1, error: numerical constraints.** Flag `minimum`, `maximum`, `multipleOf` and their kind. The message should mention that most SDK helpers can transform a schema with unsupported constraints.

**Rule 2, warning: string lengths.** Flag `minLength` and `maxLength`, and ask the author to confirm that application code checks the length.

**Rule 3, error: regex syntax in `pattern`.** Flag backreferences (`\1`, `\2`), lookahead and lookbehind (`(?=...)`, `(?!...)`), word boundaries (`\b`, `\B`) and complex `{n,m}` quantifiers with large ranges. Allow `^...$` anchoring, partial matching, groups `(...)`, the classes `[]`, `.`, `\d`, `\w`, `\s`, and `*`, `+`, `?` and simple `{n,m}`. A clean result is no guarantee, since complex patterns might still return a 400.

**Rule 4, error: keywords outside JSON Schema.** Most of these, such as `x-order`, return a 400 error naming the keyword. Typical origins are Pydantic's `json_schema_extra`, Zod's `.meta()`, ArkType's `.configure()` and MCP server schemas sent as strict tools. Run this rule on strict tools and raw schemas, where the keywords remain until someone removes them. Schemas that pass through the Python or TypeScript helpers for JSON outputs have them moved into `description`.

**Known gap.** Claude 5.5 and earlier models differ in some rules and limits, which this linter does not model.